# Choosing a way to check Claude's work

Discernment means judging whether an AI's output is accurate and relevant. Claude Academy's discernment toolkit offers several tools for it, and each one answers a different problem.

**You tend to leave the chat without stopping to verify.** Install discernment-nudge, a skill published by Anthropic. It detects complex tasks and prompts Claude to offer nudges for further validation, so opportunities to check surface while you are still in the conversation. You can install it by asking Claude.

**You work in Claude Code and want a second look.** Use the built-in adversarial review step. Claude spins up a fresh subagent that reviews your code, or another work product, from a new perspective.

**The answer contains factual claims that you have to confirm.** Ask for source grounding, which means having Claude cite the source for each claim in its response. With the citations in hand, you can quickly see what holds up and what needs more research from you.

**The subject is outside your field.** Build a panel of experts. In Anthropic's 2026 study of Claude Academy participants, lack of subject expertise was the biggest barrier to discernment that people named. Know whom you would call for a second read in unfamiliar domains, reach out before you ship, and return the favor when a colleague brings you something in your own area.

With your email connected, Claude can help find those people. The toolkit's example prompt ranks knowledge and willingness to push back above how often you email someone. It looks for people who have gone back and forth with you on the topic, get copied on it, have answered your questions about it, or own the decision that the work feeds into.